**Briefing: anthropics/claude-code-security-review**

*What it is.* The repository holds the Claude Code Security Reviewer, a GitHub Action that uses Anthropic's Claude Code tool to analyze pull requests for security vulnerabilities. The README describes it as working with any programming language. For pull requests it analyzes only the changed files, and it comments on PRs with its findings.

*What it claims.* The README sets the reviewer against traditional SAST, or static application security testing. It says that the reviewer understands what code means and what it is intended to do, where pattern matching alone would not. It also claims fewer false positives (findings reported where no real vulnerability exists), because AI-powered analysis reduces noise by understanding when code is actually vulnerable. These are the README's own claims about the tool.

*Cautions.* The README recommends using the Claude Security plugin's GitHub Action instead of this one. It also states that the action is not hardened against prompt injection attacks and should only be used to review trusted PRs.

*Licensing.* The repository is released under the MIT License, with details in its `LICENSE` file.

*Support.* Users with issues or questions are directed to open an issue in the repository. For debugging information, the README points them to the GitHub Actions logs.